**What `GetForecast` returns (C# MCP weather server)**

`GetForecast`, the forecast tool of the C# weather server in the Model Context Protocol (MCP) tutorial, returns a single string. Every forecast period contributes four lines: its name, the temperature as an integer in °F, wind speed with direction, and the detailed forecast. Periods are divided by `"\n---\n"`. In the code, `periods` is the enumerated `properties.periods` array from the National Weather Service forecast.

```csharp
return string.Join("\n---\n", periods.Select(period => $"""
        {period.GetProperty("name").GetString()}
        Temperature: {period.GetProperty("temperature").GetInt32()}°F
        Wind: {period.GetProperty("windSpeed").GetString()} {period.GetProperty("windDirection").GetString()}
        Forecast: {period.GetProperty("detailedForecast").GetString()}
        """));
```